**What is Serena in the Claude plugin marketplace?**

Serena is a plugin listed in the Claude plugin marketplace. It is an MCP server built for semantic code analysis. Its listing names three things it provides: intelligent code understanding, refactoring suggestions and codebase navigation. All three come through integration with the Language Server Protocol. Serena is aimed at people who want Claude to work inside a codebase with an understanding of how the code is structured, and the listing describes its retrieval and editing tools as operating on symbols such as classes, functions and methods.